**Q: Am I right that on Dust I can switch the model behind an agent without touching code? And if so, why does Dust favor Claude?**

Yes, that's right. Dust, an AI agent platform and Claude Platform customer, lets customers choose the model for any Dust agent from a dropdown menu, with no code changes required. Beneath the interface, every model, Claude included, gets its own prompting and context strategy, so that more capable models don't add complexity for users. As for Claude, Dust said in Anthropic's case study that in its model comparisons "Claude consistently stood out on the criteria that matter most: instruction-following, nuanced writing, and reliable tool use." That is Dust's own assessment, and it was not tied to a named Claude version.